**When does the API discard Claude Opus 5.6's earlier reasoning?**

*Designing failover: a backup model and a backup account. How do I keep thinking blocks usable?*

The API drops Claude Opus 5.6's thinking blocks in two cases. One is a request sent to a different model. The other is a request from an account that neither produced the blocks nor is linked to the one that did. On the Claude API, an account means an organization.

For model failover, keep sending the full history, blocks included, so that Claude Opus 5.6 can read them when you switch back. For accounts, pin each conversation to the one where it started.